Graduate student Kofi would like his Google Drive sorted, but he is nervous about returning to find hundreds of files moved into a layout he never agreed to.

With Claude in Chrome, the browser extension for paid subscribers, he can write a review step into the prompt. After logging into Google Drive, he sends:

```
I need to organize my Google Drive by reviewing all files and creating a logical folder structure.

- Scan Downloads, Shared with me, and the root level
- Create folders based on what you find (by project, file type, or year)
- Move files into the folders you create
- Flag anything you're unsure about or think I should delete

Before moving files: show me your proposed folder structure and any files you're uncertain about. I'll review before you finalize.
```

The closing instruction asks Claude to present its plan and its doubtful files first, so Kofi can check both.